A DevOps lead wants a policy for one family of shell commands, those starting with `curl`, without applying it to every command Claude runs. Until recently he could name only the whole shell tool, which was too broad for his team's daily work.

On third-party (3P) deployments, Claude Desktop v1.37937.0, released on 2026-08-25, changed `builtinToolPolicy` to accept argument-scoped Claude Code permission rules in addition to bare tool names. An argument-scoped rule names a tool along with a pattern for its arguments, and the entry he needs is this one:

```
Bash(curl *)
```

Two limits apply. Entries for `WebSearch` and `WebFetch` stay bare tool names, so they take no argument pattern. Entries that are not usable rules are rejected with a configuration error, which he should look for after deploying a new rule.